A platform engineer at a news organization looks after several Contentful environments used by different teams. He does not want one blanket AI setting for all of them, and asks whether access can differ from one environment to the next.

It can, through Per-Space MCP Permissions, a feature of the Contentful Remote MCP App described on the Contentful MCP listing in the Claude marketplace. The feature configures which tools are exposed to AI clients on an environment-by-environment basis. The stated purpose is scoping access to only what each team or workflow needs.

In practice he decides, for each environment, which tools that team's work calls for and exposes those. The app has to be installed in an environment before the Remote MCP server can be used there.